Comparing request payloads is the fallback for tracking down a prompt cache miss on the Claude API, and some platforms leave it as the only method. Where available, a tool that needs no payload logging should be tried first. Every request carries a `diagnostics` object whose `previous_message_id` is `null` at the start and the prior response's `id` afterward, and the `diagnostics` object in the response reports the point of divergence. This feature is cache diagnostics.